# A note to the engineer taking over our MCP tunnel stack

Welcome. Since you now run the stack behind our Claude Enterprise MCP tunnel, here is your part when a setup or connect token leaks.

You won't be first. An Owner or Primary Owner opens the tunnel's page from **Organization settings > Tunnels** (https://claude.ai/admin-settings/tunnels) and starts there immediately. Any step that doesn't name the Owner is yours.

Your biggest job is listing the certificate authorities (CAs) in use. Print the CA fingerprint for every install of the tunnel, even one that's stopped or that shares its cluster or host with another. For a Helm install, use that install's own name and cluster context. For Docker Compose, use its own deployment directory. An added host uses its first host's CA.

Read commands with their defaults in mind, unless a step overrides them. Helm commands assume `values.yaml` and the name `mcp-tunnel`, and Compose commands assume you're in the install's deployment directory. If an install was given another install name, swap it in for `mcp-tunnel` throughout its steps and commands, including on linked pages. For Argo CD or `kubectl apply`, with or without Kustomize, fall back to the Helm instructions where the tool lacks its own.

The Owner compares your list with **Certificates**, checks each token and may tell you that our own CA was revoked. Calls fail until the CA is replaced. If the leak involved a connect token, new connect tokens get deployed first, and only then do you follow "If the CA was revoked." The Owner acts on the first case that applies, and an unknown certificate or token comes earlier in the order than a revoked CA.